A team that wants Claude to convert an issue into a pull request, repair a bug described in a comment, or handle a task that comes up repeatedly can have Claude Code run as part of the repository's GitHub workflows. The integration for this is `claude-code-action`, known as Claude Code GitHub Actions. Its code lives at github.com/anthropics/claude-code-action, and its configuration consists of workflow files that the repository itself contains.